The backlog of a grocery delivery company's IT team holds tickets about Claude in Slack, and a developer wants to know which ones a single read-only script could close. An audit of Claude Tag settings through the Claude Tag API (beta, Claude Enterprise organizations only) fits three kinds of ticket:

- Nobody can tell why Claude behaves as it does in one channel, such as the dispatch channel.
- Someone needs to know where access to a sensitive system is attached, such as the pricing repository.
- Someone must report how Claude is configured in every channel.

These work because the API combines channel, workspace and organization-wide values, names the origin of each, and shows where Bundles (named sets of access) are attached. A ticket asking who changed a setting belongs to Claude Tag Activity Feed events instead.